A developer who wants to learn the essentials of working with Claude models and the Anthropic SDK can find them taught through a series of notebook tutorials that Anthropic publishes on GitHub. The material includes getting an API key, working with model parameters and streaming responses. This series is the course called "Anthropic API fundamentals", one of the five educational courses in the anthropics/courses repository and the one Anthropic suggests taking first.